# FAQ for engineers who investigate sessions on self-hosted Claude Managed Agents 0.20.0

**My `find-message` command stopped working. What replaced it?**
Release 0.20.0 broke that command in the old admin CLI. Switch to `cma-server-admin`, which comes in the new release's archive.

**Why does reading `admin/model_requests/{message_id}` return `400`?**
The route, which sits under `/cma-server/`, began requiring another beta in 0.20.0. Include this value in the request's header:

```
anthropic-beta: self-hosted-2026-12-01
```

**Which other reads need it?**
Three more under the same prefix: `sessions/{id}/sandbox`, `sessions/{id}/egress`, and `environments/{id}/sandbox_options`. Each returns `400` when the value is missing.

**Can I put the value in my client's default headers and forget about it?**
No. Add it to each request for one of those four routes, and leave the client's defaults alone.

**When should I make that edit?**
Coming from 0.18.0, make it ahead of the maintenance window along with the other preparation. A deployment on 0.17.0 or earlier adds the value after the upgrade.

**MCP calls and model calls are being rejected since the switch. Where do I look?**
See whether the deployment uses `inference.headers`, exported traces, or `OTEL_LOGS_EXPORTER`. Any of the three calls for a check of headers and telemetry when moving to 0.20.0, and rejected MCP and model calls are one possible result of skipping it.

**Could that omission cause anything else?**
Yes. The server might not start, or it might export its log.